Claude, with PubMed connected, can fill coverage gaps that appear during a literature review. It searches for papers on the missing area, evaluates them, adds the most relevant to the research roadmap (the reading guide it created earlier), and shows where they belong in the reading order. An example prompt: "I'm seeing a gap in my coverage of [specific mechanism/population/intervention]. Search PubMed for papers specifically addressing this, evaluate them, and add the most relevant ones to my roadmap. Where do they fit in my reading sequence?"